**Q: Tests are done, and Claude is parked on `wait`. Do I put the test output in the answer to `wait`? Messages API, async tools.**

No, the outcome goes to the original call. With async tools on the Claude Messages API, your next request adds two `tool_result` blocks to `messages`: one that answers the `wait` call, and a second result for the slow tool call you earlier answered with `status: "running"`. That second result holds the outcome.

Here `toolu_02` is the `wait` call and `toolu_01` is the `run_tests` call:

```json
{ "role": "user", "content": [
  { "type": "tool_result", "tool_use_id": "toolu_02", "content": "A result arrived." },
  { "type": "tool_result", "tool_use_id": "toolu_01", "content": "227 passed, 1 failed: test_login" }
] }
```

The block for `toolu_01` has no `status: "running"`, so it is a final result and ends that call.